A prompt is what a person uses to communicate with Claude, Anthropic's large language model. The best approach is to phrase it naturally and conversationally, the way one would speak to a coworker or friend. Prompts vary widely in scope. At the simple end is a question like "How do I hang a picture frame in my room?" At the complex end are multi-step projects, analysis, creative writing, coding, or technical tasks.